A nurse planning her own wedding between shifts has a board full of tasks and a nagging feeling that she forgot a few. Launching another app and combing through every card is more than she wants to do on a short break.

The Trello connector on Claude is meant for this, according to its Claude marketplace listing, which says it can "Enrich your Trello content without having to open the app". Because the Trello MCP server lets Claude interact with boards, cards and tasks using natural language, she can ask from within Claude once the connector is configured. The listing's sample request fits her case directly: "Review the tasks I have on my wedding planning board and add anything missing." The prompt asks for two things, a review of the existing tasks and the addition of missing ones to the board.